**Worked Example: Correction and Warning Under the claude-code-playground Code of Conduct**

This hypothetical case shows how the first two consequence levels in the Code of Conduct of the GitHub repository anthropics/claude-code-playground could operate.

A member uses inappropriate language while acting as the community's appointed representative at an offline event. The first question is scope. The Code of Conduct covers all community spaces, and it reaches public spaces when an individual officially represents the community. Serving as an appointed representative at an online or offline event is one of its three examples of representation, along with using an official e-mail address and posting via an official social media account. The incident is therefore in scope.

Suppose community leaders deem the language unprofessional or unwelcome and apply level 1, Correction. The member receives a written warning in private, which makes clear what the violation was and why the behavior was inappropriate. A public apology may be requested.

The document's examples of positive behavior describe a constructive response: accepting responsibility, apologizing to those affected by the mistake and learning from the experience. The same list includes empathy and kindness, respect for differing opinions, viewpoints and experiences, giving and gracefully accepting constructive feedback, and attention to what is best for the overall community rather than only for individuals.

Suppose instead that leaders apply level 2, Warning, which addresses a violation through a single incident or a series of actions. The member is warned of consequences for continued behavior and must not interact with the people involved for a specified period, whether in community spaces or on external channels like social media. Unsolicited interaction with those enforcing the Code of Conduct is barred too. Breaking these terms may lead to a temporary or permanent ban.